Two letters are enough to answer most desktop actions in computer use on the Claude API: once the application has performed a `type` or a `left_click`, it can return `OK` in the `tool_result`, together with `"toolset_name": "computer"`. Of the 17 member tools in the computer toolset (`computer_toolset_20260801`), just two call for an image in the reply, and they are `zoom` and `screenshot`.